**Textbook passage: immediate and deferred PDF processing in the Claude API**

A Python program can hand Claude a PDF in two ways. A call to `client.messages.create` uses the Messages API and returns Claude's message, which the program can print at once. The Message Batches API serves a different workload: many PDFs submitted together in one request and processed asynchronously, meaning the submitting call returns without waiting for the work to finish.

In the Anthropic Python SDK, a batch starts with `client.messages.batches.create` on an `anthropic.Anthropic()` client. Its `requests` argument is a list holding one dictionary for each individual request.

The way a PDF is described stays the same in both styles, so one helper can build the user message for either. Here `pdf_data` is the PDF as a base64 string:

```python
import anthropic

client = anthropic.Anthropic()

def user_turn(pdf_data, prompt):
    return {"role": "user", "content": [
        {"type": "document", "source": {
            "type": "base64",
            "media_type": "application/pdf",
            "data": pdf_data}},
        {"type": "text", "text": prompt},
    ]}

def submit(documents):  # maps a label to a base64 string
    return client.messages.batches.create(requests=[
        {"custom_id": label, "params": {
            "model": "claude-opus-5-6",
            "max_tokens": 1024,
            "messages": [user_turn(data, "What are the key findings in this document?")],
        }}
        for label, data in documents.items()
    ])
```

The `document` block precedes the `text` block that carries the prompt, exactly as in an ordinary Messages API call.

What differs is the return value. `submit` yields a message batch object while the work proceeds in the background. An application built on batches therefore has two more steps after submission: it checks the batch's progress, and it retrieves Claude's answers once processing has ended.